Twenty finished, idle subagents plus five active ones leave a session with no room for another, because idle ones are counted too. Archiving the threads whose work is complete is how a long session makes space for more delegation. The ceiling at work here is the maximum of 25 child threads per session in Claude Managed Agents multiagent sessions (beta), where each subagent spawned by the coordinator agent runs in a thread of its own.